**Requesting a listing change that the developer portal doesn't offer**

The Claude directory developer portal lets a connector author edit the tagline, description, icon, company details, display name, sign-in settings, and file hosts of a published remote MCP server. Some edits fall outside what the dashboard covers, and an author may also need to escalate an issue. In both cases the route is an email to `mcp-review@anthropic.com`.